# Case study: how Browserbase combines vaults and scheduled deployments

Anthropic announced scheduled deployments and environment variables in vaults for Claude Managed Agents at the same time, both in public beta on the Claude Platform. The first runs agents on a schedule, and the second gives them secure access to command-line (CLI) tools and other authenticated services. Browserbase uses both features on one project, its public catalog of browser skills that help agents navigate the web.

**Building the catalog.** Browserbase generated the catalog with Claude Managed Agents and the browse CLI, authenticated through vaults. The general mechanism is the same for any compatible tool: a developer registers an API key along with an environment variable name and the domains the key can reach, and the CLIs installed in the agent's sandbox then use it for authenticated API calls.

**Why this CLI qualifies.** Most CLIs that send their key in an HTTP request work with vault environment variables. The Browserbase CLI is one, as are the KERNEL, Notion, Ramp and Sentry CLIs. The Browserbase and KERNEL CLIs were also what first gave Managed Agents browser capabilities, letting agents navigate and interact with the web alongside their other tools.

**Keeping the catalog accurate.** A scheduled deployment validates the catalog periodically. This is recurring work of the kind the feature was designed for; Anthropic's own examples are a nightly data sync, a weekly compliance scan and a daily digest. Any live scheduled deployment can be paused, resumed or archived at any time, and additional runs can be triggered on demand.